Priya, a freelance mobile developer, is adding Zoom meetings to a tutoring app built with React Native. She has installed the package but is unsure which pieces to import so that her screens can reach the meeting features.

The partner-built Zoom plugin for Claude, kept in the GitHub repository anthropics/knowledge-work-plugins, has an example for this in its React Native Meeting SDK skill. The example is called the Provider Hook Pattern, and it brings in two names from one package:

```tsx
import { ZoomSDKProvider, useZoom } from '@zoom/meetingsdk-react-native';
```

`ZoomSDKProvider` is the provider and `useZoom` is the hook that a component calls to get the wrapper. The example's advice is "Use wrapper context consistently." For Priya, that means each screen that deals with meetings should reach the wrapper through this same provider and hook pair.